**I'm new to Claude Code plugins and assumed a slash command would be a JavaScript module or some JSON manifest. Is that how they're written?**

No, they are Markdown files. In the examples from the command-development skill of the plugin-dev plugin (in Anthropic's claude-plugins-official repository), each slash command is a `.md` file in the plugin's `commands/` directory, such as `commands/analyze.md` or `commands/full-audit.md`. The file opens with YAML frontmatter, a settings block between two `---` lines, and the prompt text follows below it. The examples use frontmatter fields such as `description`, `argument-hint`, `allowed-tools` and `model`. The start of `commands/full-audit.md` shows all four:

```markdown
---
description: Complete code audit using plugin suite
argument-hint: [directory]
allowed-tools: Bash(*)
model: sonnet
---

Running complete audit on $1:
```

Not every example sets every field. `commands/gen-api-docs.md` has only `description` and `argument-hint`.